**Q: A colleague told me Claude Tag setup has four steps, but might show me fewer. What are they, and why would some be missing?**

The setup page for Claude Tag (Claude in your Slack channels, on Team and Enterprise plans) goes in this order:

1. Pair your Slack workspace by installing the Slack app and redeeming a pairing code.
2. Connect GitHub.
3. Buy usage credits.
4. Launch Claude Tag, which adds Claude to channels and turns it on.

The two middle steps are conditional. Connecting GitHub appears only when your organization hasn't installed the Claude GitHub App, and you can skip it. Buying usage credits appears only when your organization pays by card in US dollars and has no credits.